**How to Present Batch Outreach with the outreach-composer Skill**

When an outreach sequence goes to a list instead of a single prospect, the outreach-composer skill in Anthropic's Small Business plugin (GitHub repository anthropics/knowledge-work-plugins) has Claude present it for approval in a batch format. These steps follow the skill's sample output, which covers 12 fictional prospects.

1. **State the structure.** All 12 prospects in the sample receive the same 4-message sequence.

2. **State the personalization plan.** Each message 1 opens with that company's own trigger, meaning a specific event such as a job posting or a second location. The sample uses no shared opener and no merge-field templating.

3. **Show one fully worked example.** The sample prints message 1 in full for Ridgeline Property Group.

4. **Tabulate the other openers.** A table lists how message 1 begins for every other company. Where no trigger was found, as with Alder Ridge in the sample, the company gets an honest cold intro that is shorter.

5. **Separate verified from inferred contacts.** The skill tells Claude to do this always. An inferred contact is one whose address has not been verified. The sample warning reads:

```
⚠ 3 of 12 contacts are inferred, not verified: Corwin & Bay, Delta Park, Sunfield.
  Recommend confirming those addresses first — bounces at volume hurt your
  sending domain for months, including your customer mail.
```

6. **Offer more than yes or no.** The sample closes with "Approve all 12, approve the 9 verified only, or make changes?"

The skill gives two reasons for the last two steps. The owner gets a real choice instead of an all-or-nothing one, and the owner cannot be expected to know about the domain-reputation risk.